Clutter has built up at a ski resort: a dozen near-identical copies of its guest-help Claude agent, a home-made flag marking which conversations are "still alive," and a fresh runtime setup for every chat.

Claude Managed Agents has a lifecycle for each of these. Agents go through create, update, list-versions and archive, so the developer updates one agent, reviews its versions and archives the leftover copies. Sessions have status transitions, semantics for the idle and terminated states, and resume rules, which take the place of the home-made flag when a guest returns after lunch. Environments have cloud and networking configuration, management endpoints and a reuse model, and the developer should follow that model when deciding whether a new chat needs a new environment.